**Seeing what will wake the session**

A release manager asked Claude Code to check the build every weekday morning. Before he walks away from a session, he wants a record of everything scheduled to wake it and whether each item repeats.

The input of a Claude Code `Stop` hook, which runs when the main agent finishes responding, includes `session_crons` when the task registry is reachable. Each entry describes one session-scoped scheduled wakeup, sourced from `CronCreate`, `ScheduleWakeup` or `/loop`:

```json
{
  "id": "cron-001",
  "schedule": "0 9 * * 1-5",
  "recurring": true,
  "prompt": "check the build"
}
```

The `id` identifies the cron task, and `schedule` is a cron expression. `recurring` is `true` for tasks that re-fire on every match and `false` for one-shot wakeups whose schedule encodes a single fire time. `prompt` is the text submitted when the cron fires, capped at 1000 characters with a `… [+N chars]` marker. His hook writes these four fields to a file.